**Does `ant apply` have its own schema for environments?**

*I expected some special manifest wrapper. I just need a cloud environment for Claude Managed Agents with restricted networking where package managers still work.*

No wrapper is involved. The YAML file holds the environment create body itself:

```yaml
# environments/cloud.yaml
name: summarizer-env
config: {type: cloud, networking: {type: limited, allow_package_managers: true}}
```

`type: cloud` selects a cloud environment, `networking` with `type: limited` limits the network, and `allow_package_managers: true` allows package managers. Sync it with the Anthropic CLI, version 2.18.0 or later, by running `ant apply environments/cloud.yaml`. The command prints a plan, asks for confirmation in a terminal, and records the environment's ID in `claude-lock.json`.